`claude update` is the first thing to run when Claude Code's `/ship` command, which opens pull requests, is missing on your own machine. Enter it in your shell:

```bash
claude update
```

Then quit and start `claude` again. In VS Code, update the extension instead, and in the Desktop app, update the app; start a new session afterward in both cases. If `/ship` still doesn't appear, quit and start `claude` once more, because a new feature can take a second start to show.